**Two user profiles share one `reference_id` after a slow signup call. Which is the real one?**

The one whose ID the create response returned. On Claude Platform, a user profile is the record for one end customer. The SDK can retry a create request that times out, so a single call can leave two profiles behind.

```python
profile = client.user_profiles.create(
    access_type="passthrough",
    external_user_details={"reference_id": "cust-8f2a1c", "country": "US"},
)

print(profile.id)
```

In this Python example, `profile.id` is the only `uprof_` ID to store on your customer record and send on that customer's requests. The other user profile is harmless, and you can delete it.